**I assumed Amazon Bedrock was the only way to use Claude on AWS. Finance wants the spend to go through AWS Marketplace. Are there other choices?**

There is one built for that case: Claude Platform on AWS. It is an alternative to calling Claude through Amazon Bedrock's `bedrock-runtime` endpoint (the one with the `InvokeModel` and `Converse` APIs), and three traits define it:

- Anthropic operates the service.
- Billing runs through AWS Marketplace.
- Access to features is typically same-day.

Read "typically" as the usual pattern and not as a guarantee for every feature. Teams that already run Claude on Bedrock have a migration guide they can follow.